Some Claude API keys are personal or service account keys whose scope is the organization. Requests made with such a key should state which workspace they are for by sending its ID. Developers using the Anthropic TypeScript SDK can do this request by request through an option that the SDK provides. The header that holds the workspace ID is named `anthropic-workspace-id`.